Getting plugins from someone else's curated collection into Claude Code takes two steps. The collection, called a plugin marketplace, is added first, and its plugins (bundles of customizations such as slash commands and hooks) are then browsed and installed using the `/plugin` menu. The first step uses this command, with the user or organization and the repository name filled in:

```
/plugin marketplace add user-or-org/repo-name
```